A contractor named Declan is wiring alerts for a retailer's key-management bot. The bot sometimes receives HTTP 403 when it tries to turn a disabled Claude API key back on, and his alert currently says only "forbidden", which leaves the on-call staff with nothing to go on.

The Claude API's Enable API Key endpoint, `POST /v1/organizations/api_keys/{api_key_id}/enable`, lists two error codes of its own for status 403: `api_key_requester_unconfirmed` and `sandbox_egress_restricted`. Each arrives as the value of `error.details.error_code` in the response body.

Declan changes the alert to print that field, so staff can see which of the two codes came back. He keeps a default message as well, since the endpoint can also return the general HTTP errors that any method may produce. Its two limit-related codes, `org_api_key_limit_exceeded` and `workspace_api_key_limit_exceeded`, use status 400 instead.